# Retrospective: an EFS save in the Claude Console that needed a second click

**Background.** A platform team had connected a Google Cloud Storage bucket for customer-owned storage under Enterprise Frontier Safeguards (EFS, beta), and the bucket had passed **Test setup**. Passing the test assigns the bucket to nothing; it still has to be selected in each workspace that should use it.

**What the admin did.** On the workspace's Data retention page, she selected the **Enterprise Frontier Safeguards** card, chose the bucket under **Sealed Safety Data storage** and saved. The bucket was accepted. Had Anthropic refused it at that point, the next step would have been contacting the Anthropic account team before connecting any other bucket.

**What looked wrong.** A save turns Anthropic Human Review off, a change that can need up to 2 hours. The check is the **Case review by** value in the workspace's side panel on the Workspaces page, which should read **My organization**. It did not.

**What fixed it.** She reopened the workspace on the Data retention page and clicked **Save** again without editing anything. The panel later showed **My organization**. If saving again had been impossible, or the value had stayed wrong, the team would have held real traffic and contacted its account team.

**Follow-up items.**

1. Assign Safety Case reviewers. EFS always runs with Anthropic Human Review off, which puts the review work on the team.
2. Pause the plan to reuse the bucket across many more workspaces until the account team has been consulted. Buckets and workspaces are both limited in number, and exceeding a limit is silent: data doesn't arrive in the bucket while the Claude Console reports no error.